Manifest is one of the three tags, or endpoint groups, in the Zoom Marketplace API, and it contains three operations according to the Zoom plugin's reference in Anthropic's knowledge-work-plugins repository. `validatingManifest` validates an app manifest. `getAppManifest` exports an app manifest from an existing app. `updateAppByManifest` updates an app by manifest. The last two share a path and differ in method.

```
POST /marketplace/apps/manifest/validate   validatingManifest
GET  /marketplace/apps/{appId}/manifest    getAppManifest
PUT  /marketplace/apps/{appId}/manifest    updateAppByManifest
```